A well-built Claude Code slash command does one job, can be found in `/help` through a clear description, and always states its arguments in the `argument-hint` frontmatter field. It also keeps `allowed-tools` as restrictive as possible, has had every feature tested, explains complex logic in comments, and accounts for errors such as a missing argument or file. These seven points form the Best Practices Summary of the plugin-dev command-development skill in anthropics/claude-plugins-official.